**Decision guide: a Snowflake SQL API v2 call went wrong**

The snowflake-api skill in Anthropic's claude-tag-plugins repository documents several failures in its endpoint reference, each calling for a different response.

**The response is `422 Unprocessable Entity`.** The HTTP request was well-formed and the SQL statement itself failed. Snowflake uses this status for SQL-level problems such as a syntax error, an object not found, or permission denied on a table. Read `message` and `sqlState` in the response body, and do not retry blindly.

**The error says a table "doesn't exist."** Check quoting first. Snowflake uppercases unquoted identifiers, so `my_table` and `MY_TABLE` name the same object, while the quoted lowercase `"my_table"` names a different one.

**The statement is `PUT` or `GET`.** These stage file-transfer statements do not work through the SQL API, and a driver is needed for them. Some stored procedures that return Arrow-format result sets also fail.

**Fetching an old statement handle returns `404`.** A statement handle identifies a submitted statement, and its results are retained for 24 hours. Past that point, re-running the SQL is the only way to reproduce the result.

**A POST has to be sent again.** POSTs are not idempotent by default. The first attempt should carry a `requestId` query parameter, a UUID. A retry carries the same `requestId` together with `retry=true`, and Snowflake dedupes against that ID for 24 hours:

```
POST /api/v2/statements?requestId=...
POST /api/v2/statements?requestId=...&retry=true
```